**Q: I inherited a self-hosted Claude Managed Agents deployment and have to restore its database. The handoff notes mention "workload authorization grants." Relevant?**

Yes, and it matters before you run any restore command. If the deployment uses workload authorization grants, a database restore can remove their credentials. Confirm whether grants are in use, and if they are, read the rollback rules for grants first.

Treat this as one of several things that a restore of self-hosted Claude Managed Agents can take away. The restore also discards everything that clients have written since the backup started, and it lifts agent pauses that were applied after the backup, including those from risk detection.